**We finished our first eval last week and the baseline score is clearly low. Which hillclimb goal makes sense?**

Choose to raise the headline metric, meaning the main score your eval reports. In the `/claude-api hillclimb` workflow, which improves a Claude-powered app by repeatedly changing it and re-running a fixed eval, that is the recommended goal when two conditions hold: the eval is new, and its score has obvious room to grow. Your situation meets both. The recommendation is tied to those conditions and is not a default for every project. The workflow also offers cutting cost per request, cutting latency, or moving to another model. With the score as your target, the other recorded metrics become guardrails that must not regress outside noise.